A wedding planner messages an agent that is halfway through checking availability at a long list of venues. She wants to add that the guest count has changed, but the agent, built on Claude Managed Agents, has tool calls still running.

Async tools address this. Anthropic launched them in beta for Claude Managed Agents on December 9, 2026. With async tools, the agent can keep working and respond to messages while its tool calls run. You turn them on when you create a session, by setting `async_tools`:

```json
{
  "async_tools": {"type": "enabled"}
}
```

This snippet shows only that one field of the session creation request. The setting comes with a warning: async tools change how your client answers tool calls. The planner app's developer should learn the new handling and review the client's tool-answering code before enabling it.